A developer writing an internal SDK wrapper for a ski-resort booking company attaches a short data-handling label to every Claude API route the wrapper exposes. Two routes remain blank: the one that uploads packaged trail-report instructions, and the message call that uses them.

Those packages are Agent Skills, bundles of instructions, metadata and optional scripts or templates that Claude uses when relevant. Both routes get the same label: not eligible for zero data retention (ZDR). The status applies to `/v1/skills` and to `/v1/messages` requests that use `skills`. Agent Skills fall outside ZDR arrangements, and Skill definitions and execution data are retained under Anthropic's standard data retention policy. Labeling only the upload route would leave the wrapper incomplete, because a Messages API call that uses a Skill has the same status.